Tomás, a freelance developer, has finished six tools for a gym's membership system: three look things up, two edit member records, and one removes them. Each has a name and a description, but nothing marks which tools change data. The gym wants the server in Anthropic's directory as an MCP connector, a server that exposes tools to Claude.

What's missing are tool annotations. Every tool in a submitted connector must include a `title` and the applicable hint:

- `readOnlyHint: true` for read-only tools
- `destructiveHint: true` for tools that modify or delete data

Tomás adds a `title` to all six tools. The three lookup tools get `readOnlyHint: true`. The removal tool gets `destructiveHint: true`, and so do the two editing tools, since that hint covers modifying data as well as deleting it. Claude can use these hints to decide when to ask the user for confirmation.